A lighting wholesaler notices that a normally quiet item flew off the shelf last week, and he is tempted to buy two months' worth at the new pace.

The inventory-planner skill, part of Anthropic's small-business plugin, warns against ordering into a one-week spike. A single bulk order makes an ordinary item look like a runaway for seven days, and 60 days of cover (stock to last that long) sized on that rate leaves the owner with a pallet to look at for a year. When the 7-day sales rate far exceeds the 28-day rate and the orders show one large sale, the skill sizes on the 28-day rate. Its example compares 5.8 per day with 0.4:

```
7-day rate is 14x the 28-day rate. Looking at the orders: one sale of 40 units
on the 9th. That is a job, not a trend. Sizing on the 28-day rate and noting
it in case that customer comes back.
```